Before a prebuilt worker on your own host can be put to use with Claude Managed Agents, the requests involved have to opt in to a beta. Prebuilt self-hosted workers, which claim queued agent sessions and run them in a sandbox that you operate, still have beta status on both the Claude API and Claude Platform on AWS. The opt-in takes the form of a required beta header, whose exact value is:

```
managed-agents-2026-04-01
```